A knowledge-management lawyer reading through Anthropic's claude-for-legal repository notices rules about quotations and page citations inside a drafting skill and wonders whether that is their official home or a copy. The brief-section-drafter skill of the litigation-legal plugin says it is a repetition. The canonical statement of its two record-fidelity rules lives in the shared guardrails of the plugin's `CLAUDE.md`. The first rule is that verbatim quotes from the record must be verbatim. The second is that pinpoint cites, which point to a specific spot in the record, must support the whole proposition. Together they govern every citation and every quotation in advocacy drafting. The skill repeats them because, in its words, it is "the most common place the rule gets tested". For the authoritative version, the lawyer should look in `CLAUDE.md`.